**Q: If someone leaves a syntax error in `managed-settings.json`, Claude Code just carries on without those settings, doesn't it? Asking before we roll out a Claude Desktop update.**

That was the earlier behavior. In a breaking change for third-party (3P) deployments in Claude Desktop v1.46388.1 (2026-09-04), Claude Code began refusing to start when its managed settings cannot be parsed, and it names the source at fault. This applies to a device's `managed-settings.json` file, a drop-in, the device-management plist, and the Windows policy registry value.

Sessions on that device won't start until the file or value is fixed or removed. Check that these sources parse on your managed devices before rolling out this version.